Inspecting or validating what Claude returns during a tool conversation is possible without leaving the Go SDK's beta tool runner for the Claude API. Advance the runner with `NextMessage()` or iterate with `All()`, and read every message as it arrives. If what you see calls for a change to the following request, make it through the runner's public `Params` field.